**Questions and answers: the day record in morning-plant-pulse**

*What is a day record?*
It is the stored entry that the morning-plant-pulse skill (Claude for Manufacturing plugin) writes for each production day. Its key is `<site>_<YYYY-MM-DD>` and its fields follow `shared/contracts/pulse-day-record.md`.

*What does `data_complete: false` signal?*
It marks a record whose day lacks full data. A missing export sets it, with the gap named and the metrics null rather than zero.

*How does a new dashboard get any history?*
The run that creates the dashboard back-fills when the exports span several production days. It writes a record for each day fully covered by the planning, production and downtime exports. Days with partial coverage are written `data_complete: false`, so the trend shows a gap there and not a bad day. Back-filling happens on the first run only, and later runs write just their own day.

*What does `data_problems_count` hold?*
It equals the count of the numbered Data problems table. Mismatched keys are routed by class before numbering, and that table receives class 1 (orphan), 2 (format drift), 3 (leading zeros), 4 (revision suffix), 5 (case and whitespace) and 8 (duplicate key), plus any class 6 one-sided record with `contradicted_by` set. Class 7 (date window) is reported on the coverage line of the freshness banner, so it is not a numbered row.

*Is any downtime left out of the stored figures?*
Yes. A downtime record from `breakdown-diagnosis` that has no `safety_flagged` is blocked and falls outside every downtime figure stored. On the page it comes first under "Blocked — safety status unknown" and is excluded from the two rankings, the totals and the pricing. The rule leaves MES and historian rows untouched.